**Q: We control the Claude Code CLI with server-managed settings today. Will those keep working after we move from Claude Enterprise to a cloud provider?**

They won't. Server-managed settings don't apply when the Claude Code CLI runs on a cloud provider, so the policy has to reach each machine another way.

You have three delivery options for Claude Code CLI policy: a file, a macOS profile, or the Windows registry. Include this in your plan for moving to Claude Desktop on 3P (the desktop app on a third-party provider), since configuring Claude Code CLI users is one of the decisions to settle before your pilot.